A design project's decisions can be scattered across Slack threads, meeting notes and the screenshots people kept pasting, while the design review needs a single document. Claude Cowork can pull that material together into one spec that is ready for review. Claude Academy walks through this workflow, from setup to the prompt to keeping the spec fresh, in the use case titled "Design spec from scattered threads."